**Starting Claude Code background processes through a corporate launcher**

Background processes that Claude Code starts run unwrapped unless you name a launcher. On macOS or Linux with v2.1.210 or later, you can supply the launcher command as a string that becomes the start of the argument list, with Claude Code's own command line added after it. Your launcher has two obligations: `exec` into Claude Code and follow the launcher contract. Only user or managed settings accept the key, named `processWrapper`:

```json
{ "processWrapper": "/opt/corp/launcher --profile claude" }
```